# Decision guide: how often to review Claude Enterprise spend

An organization on Claude Enterprise needs a spend-governance posture: a position on where the defaults sit (such as the default model and effort level), how often spend gets reviewed, and what happens before a spend cap moves. No menu of preset options exists for this. Two judgment calls settle it.

## Call one: the review cadence

Begin with a monthly review. Once the defaults are in place, spend moves slowly, so one pass a month over the analytics dashboard is enough to spot a trend while you still have settings you can change in response.

| Situation | Cadence |
|---|---|
| Starting point, with defaults set | Monthly |
| First months of a rollout | Weekly or biweekly |
| A new surface or a new group is coming online | Weekly or biweekly |
| The budget has no headroom | Weekly or biweekly |
| The need for changes has begun to plateau | Stretch the interval back out |

The three middle rows are examples of one condition: the picture of your spend is still forming. A surface here means a place where members use Claude, such as chat, Cowork or Claude Code. Cowork and Claude Code are agentic surfaces, where Claude takes many steps on its own, and they tend to consume more per task than a single chat exchange.

## Call two: whether any group needs a separate review

Ask whether your organization has a regulated group whose spend needs separate oversight.

- **If it does,** give that group its own review with its own owners. This review is added on top of the cadence that the rest of the organization runs, whichever cadence that is.
- **If it does not,** the organization-wide review covers every group.